**Annotated script: `create-agent.sh` for Claude Managed Agents**

The bash script below uses cURL, with no SDK, to create a Claude Managed Agents (beta) agent that has no shell tool and no web tools.

```bash
export ANTHROPIC_API_KEY="your-api-key"

HEADERS=(
  -H "Content-Type: application/json"
  -H "x-api-key: $ANTHROPIC_API_KEY"
  -H "anthropic-version: 2026-10-21"
  -H "anthropic-beta: managed-agents-2026-04-01"
)

curl -X POST https://api.anthropic.com/v1/agents \
  "${HEADERS[@]}" \
  -d '{
    "name": "Restricted Agent",
    "model": "claude-opus-5-6",
    "tools": [
      {
        "type": "agent_toolset_20260401",
        "default_config": { "enabled": true, "permission_policy": { "type": "auto" } },
        "configs": [
          { "name": "bash", "enabled": false },
          { "name": "web_fetch", "enabled": false },
          { "name": "web_search", "enabled": false }
        ]
      }
    ]
  }'
```

**Note 1, the array.** `HEADERS` collects four `-H` options: the JSON content type, the API key, the API version `2026-10-21` and the Managed Agents beta header. Writing `"${HEADERS[@]}"` passes all four to `curl`.

**Note 2, the top level.** Three fields are enough for this body. `name` labels the agent, `model` selects `claude-opus-5-6`, and `tools` says what the agent can use. Neither `default_config` nor `configs` belongs beside them, since both are nested inside the toolset entry.

**Note 3, the single `tools` entry.** `agent_toolset_20260401` is the set of built-in tools. The entry keeps that toolset and subtracts three members: `bash`, `web_fetch` and `web_search`.

**Note 4, the `bash` line.** Because `bash` is a member of the toolset, an agent that shouldn't have it needs `{ "name": "bash", "enabled": false }` in `configs`.

**Note 5, approvals.** The `auto` permission policy can pause a tool call for approval. Answer `deny` when the run has no one watching it, and never answer `allow` to every paused call.